**Help, I updated a Claude Tag credential with one new host and the old hosts disappeared!**

That's how list fields work in the Claude Tag API (beta, Claude Enterprise organizations only). Sending `allowed_hosts` or `path_prefixes` in an update swaps out the entire list rather than appending to it. To keep existing entries, include them alongside the new one. Adding a host widens what the credential matches, so the secret must come along too:

```json
{
  "allowed_hosts": ["api.example.com", "files.example.com"],
  "auth": {"type": "basic", "username": "USER", "password": "PASS"}
}
```

Top-level fields that you leave out are untouched. A body with only `display_name` replaces the name and keeps the hosts, paths and `auth` as they were.